Seventeen models let a Managed Agents user on Amazon Bedrock tune the balance between thorough output and token use. By family, they are Claude Opus 5.6, 5.5, 5, 4.8, 4.7, 4.6 and 4.5; Claude Sonnet 5.6, 5.5, 5 and 4.6; Claude Fable 5.2, 5.1 and 5; Claude Mythos 5.2 and 5.1; and Claude Haiku 5.5. For any of them, the setting to use is `effort`, which goes either in a session's model override or on the model object of the agent.